# Predicting whether a request will return thinking token estimates

A streaming Claude API request can report roughly how many tokens Claude has spent on reasoning. The feature is in beta. Sending the `thinking-token-count-2026-05-13` beta header adds an `estimated_tokens` field to `thinking_delta` events, so a delta inside a `content_block_delta` event looks like `{"type":"thinking_delta","thinking":"","estimated_tokens":150}`.

The header alone doesn't guarantee estimates. The outcome also depends on the model and on `display`, the setting that controls which thinking text the response shows. Claude Opus 5.6 and Claude Sonnet 5.6 send estimates whatever `display` is, `"summarized"` included. Other models send them with any value except `"summarized"`.

An app can encode the rule once and use it to decide whether to draw a progress meter. This plain Python helper assumes that the beta header is sent:

```python
ANY_DISPLAY = {"claude-opus-5-6", "claude-sonnet-5-6"}

def expects_estimates(model: str, display: str) -> bool:
    return model in ANY_DISPLAY or display != "summarized"
```

| Model | `display` | Result |
| --- | --- | --- |
| `claude-sonnet-5-6` | `"summarized"` | `True` |
| `claude-opus-5-6` | `"titles"` | `True` |
| `claude-opus-4-8` | `"summarized"` | `False` |

In the third row, a meter would sit at zero for the whole response, so the app leaves it out. The first row is useful because Claude Sonnet 5.6 holds each summary until the block's reasoning ends, and the estimate gives the user something to watch in the meantime.

A `True` result permits a progress meter and nothing more. The values are approximate, so code that records spending reads the billed token count from the response's `usage`.